A real-estate listing service has its agent set the target city once at the start, then resize photos for hours. It works in most runs, until one batch lands in the wrong folder with no city set.

The agent runs in a Claude Managed Agents cloud environment with async tools (beta, header `managed-agents-2026-04-01`), where its scripts share the thread's shell. The working directory and environment variables can carry over from one `bash` call to the next, even across scripts, which is why the setup usually appears to stick. The shell can restart at any time, though, so that state isn't dependable.

Make each call self-contained:

```bash
cd /work/listings && CITY=lisbon ./resize.sh
```

This also keeps a call from inheriting a directory or variable that another script left behind.